# A Tour of the Zoom Plugin's Files

The Zoom plugin is a Claude plugin for Zoom integration work, stored at `partner-built/zoom-plugin` in anthropics/knowledge-work-plugins. Because installation means installing this directory as a local Claude plugin, its files are worth knowing by name.

**`.claude-plugin/plugin.json`** is the plugin manifest.

**`.mcp.json`** contains the definitions of the bundled Zoom MCP connectors.

**`AGENTS.md`** serves other tooling. The Claude plugin is the primary packaging, and this file is included for agent ecosystems that look for a discovery file at the repo level.

**`skills/`** is what the README calls the reusable core, together with the `SKILL.md` files inside it. The slash workflows are implemented here as skills, and the original Zoom product-specific reference library is kept here too. That library has folders named `general`, `rest-api`, `meeting-sdk`, `video-sdk`, `webhooks`, `websockets`, `oauth` and `zoom-mcp`. They act as supporting references rather than the main way in.

A command's name does not always match its folder. Three workflows that route into implementation material show the pattern:

| Command | Skill file | Routes into |
|---|---|---|
| `/build-zoom-rest-api-app` | `skills/rest-api/SKILL.md` | Zoom REST endpoints, scopes and resource patterns |
| `/build-zoom-meeting-sdk-app` | `skills/meeting-sdk/SKILL.md` | Embedded Zoom meeting implementation details |
| `/build-zoom-video-sdk-app` | `skills/video-sdk/SKILL.md` | Custom video-session implementation details |

The plugin is released under the MIT license.